**Replacing `fine-grained-tool-streaming-2025-05-14`**

The `fine-grained-tool-streaming-2025-05-14` beta header should be replaced when Messages API code moves to Claude Sonnet 5.6 from Claude Sonnet 4.5, Claude Sonnet 4, or Claude Haiku 4.5. Its replacement is a setting placed on each user-defined tool that needs it:

```json
"eager_input_streaming": true
```

Keeping the header can break requests. When a Claude Sonnet 5.6 request includes a computer use or browser use toolset, sending this header returns a 400 error.